"A dreadful chatbot that no one wants to interact with" is what Lyft set out to avoid when it looked for an AI model to handle customer support. The phrase comes from Lyft's Elyse Hovanesian, Product Lead for AI in Support. What the company wanted instead was an assistant combining confidence and capability with warmth and genuineness, and that personality dimension was the deciding factor in its choice of Claude.